**Keeping hidden files hidden when Claude can read the terminal**

A file that you keep from Claude can still show up in the output of a terminal command. In the Claude Code VS Code extension, where Claude can look up integrated terminal text from version 2.1.339 on, that text passes through none of the file protections you may depend on: not `Read` rules, not hooks on the `Read` tool, and not the sandbox. The safeguard is to have Claude ask before each terminal read. An `ask` permission rule naming `mcp__claude-vscode__getTerminalCommands`, the tool Claude uses to read terminal commands, does that.